**Q: Claims only reachable through an internal API. Can the fraud-detection skill in anthropics/healthcare still load them?**

A: It can. For this case the skill's LOAD-CLAIMS guide, which covers getting a payer's raw claims into the skill's canonical schema, has Claude ask for three things: the endpoint, the authentication details, and one example request. Claude then writes a fetch script for that payer:

```
ingest/<payer>/fetch.js
```

The script paginates through the API's results and writes them out as ndjson. From that point the output is treated as a flat file.